Were the application's model and `effort` values ever compared with alternatives on an eval, or were they picked once and left alone? A Claude API cost profile drawn from code asks this, along with a second question: has a newer model appeared in the same tier? Staying one or two generations back is noted as an opportunity, since moving up to the tier's current model is one of the levers for cutting cost. Both questions belong to the model and effort check.